The CTO of a library-catalog chatbot company wants university clients to choose who holds their Claude safety data, and she also wonders whether her own engineers' internal use could be covered by the same effort. She doesn't know whom to ask or in what order.

The feature is Enterprise Frontier Safeguards (EFS), and offering it to customers, currently in beta, takes Anthropic's approval. If her company isn't yet approved to use EFS itself, it applies for EFS first. To ask about approval to offer it, she contacts the company's Anthropic account team, or the Anthropic sales team at https://claude.com/contact-sales if there's no account team. The engineers' own work follows a different path, which is getting EFS for the internal organization. On Amazon Bedrock, applying and setup follow the Bedrock-specific EFS guide.